A developer works on a log-analysis agent from a remote build server that has no browser. He runs the ant CLI there with `ant beta:sessions connect` and `--web`, then tries the printed URL on his laptop. It doesn't connect.

The `--web` option serves the Claude Console's viewer for a Claude Managed Agents session from a local server on `127.0.0.1`, and that server accepts no connections from other machines. The design keeps credentials inside the CLI: the page sends requests only to the local `ant` process, and that process makes the API requests.

On a machine with no browser, the way forward is the terminal view. He presses Ctrl+C and reruns the command (CLI version 1.32.0 or later) in an interactive terminal without `--web`:

```bash
ant beta:sessions connect sesn_011CZkZAtmR3yMPDzynEDxu7
```